A chess coaching site wants a side panel showing how Claude reasoned about a position. The Java backend prints the reasoning from each Claude Opus 5.6 response, but the panel is always blank, and the developer suspects a parsing bug.

The parser is fine. Thinking display, the setting that decides whether thinking text is returned, defaults to omitted on Fable 5, 5.1 and 5.2, Mythos 5, 5.1 and 5.2, Opus 4.7 and later, and Sonnet 5 and later. With that default, the thinking text is empty. To receive summarized thinking, the request opts in by setting `display` on `ThinkingConfigAdaptive`, the Claude Java SDK type for adaptive thinking, in which Claude decides when and how much to think:

```java
MessageCreateParams params = MessageCreateParams.builder()
    .model("claude-opus-5-6")
    .maxTokens(16000L)
    .thinking(ThinkingConfigAdaptive.builder()
        .display(ThinkingConfigAdaptive.Display.SUMMARIZED).build())
    .addUserMessage("What are White's plans after 1. e4 e5 2. Nf3 Nc6?")
    .build();
```